**A crash during a pause and the history it leaves**

A film festival's programming assistant saves its chats to resume the next morning. One evening an error hits while the program is pausing for a slow screening-schedule job, and the saved history ends with a tool call that has no result. The code had appended Claude's reply the moment it arrived.

With async tools on the Claude Messages API, a loop may leave a `wait` call unanswered until background work finishes, which is called a hold. Anthropic's Python example stores a response with tool calls only when the hold is over and each call has its result. The two writes are the last lines of the pass:

```python
late_results = take_finished(limit)  # the hold happens here
# build first_results, one result for each call
add_response(response.content)
add_results([*first_results, *late_results])
```

An error during the hold therefore happens before the response enters `messages`, so it can't leave a call unanswered there.